Priya maintains an open-source charting library on `github.com`. Whenever an automated check turns up bugs in a contributor's pull request, she copies the notes from her terminal into the discussion by hand.

Ultrareview, the cloud-based multi-agent code review in Claude Code, can do that step for her. It is a research preview feature, started with `/code-review ultra`. On Claude Code v2.1.227 or later, when the target is a pull request on `github.com`, Claude can post the finished findings to the PR as a single plain comment from Priya's own GitHub account.

```text
/code-review ultra 1234 --post
```

The comment ends with a "Generated by Claude Code" note. It isn't a review or an approval, so approving the pull request remains a separate step. When Priya reviews a local branch instead of a pull request, Claude Code shows the findings in her session only.